**Q: I assumed I'd have to hook up my own calendar and files for the agent-sdk-workshop Chief of Staff exercise. Is that right?**

No. The Chief of Staff breakout in Anthropic's agent-sdk-workshop runs on mock data, which comes in three kinds. The calendar covers the next few days of meetings, with context-rich notes. The documents include board pre-read questions, a Q1 priorities draft, and account notes for an upcoming customer call. The knowledge base holds the executive's communication preferences, board protocol, and email templates. Your agent draws on these three collections to prepare material for a startup CEO who has a board meeting the next day.